**Q: LangGraph agent on DataRobot. Which skill in the DataRobot Agent Skills plugin?**

Use `datarobot-agent-assist-build`. The Claude marketplace listing for DataRobot Agent Skills says this skill applies when a user wants to design, build, code, or deploy an AI agent on DataRobot, and LangGraph is one of the terms that its description names as a cue for using it.

Other cue terms in the description include `agent_spec.md`, "dress rehearsal", the DataRobot agent template, CrewAI, LlamaIndex, and NAT. So a request mentioning CrewAI or LlamaIndex instead of LangGraph points to the same `datarobot-agent-assist-build` skill.